Yesterday Noor started a rebase on her bioinformatics scripts, hit a conflict, and went home. Today she wants a pull request opened, and Claude won't commit or push.

Claude Code's `/ship` command, which opens the pull request, needs a branch that it can commit to and push. These git states get in the way:

| State | What to do |
| :- | :- |
| Detached HEAD state | Check out a branch |
| The middle of a rebase | Finish the rebase |
| The message `A merge, rebase or similar is unfinished here` | Finish or abort the git operation |

Aborting can discard work, so Noor weighs what she has already resolved before choosing it. She finishes the rebase, and then runs `/ship` again with the same arguments that she typed earlier.